**Q: If we integrate signing in with Claude today, can I treat the API surface as frozen and hard-code everything?**

No. Signing in with Claude is a Beta Service, which means prerelease software. Its endpoints, its parameters and its behavior can all change while the beta runs, so code written against today's version may need updating later. Anthropic also warns that it might not be suitable for production use, and you should weigh that before you make it something your users depend on.

On the contractual side, the Beta Service is provided under your agreement with Anthropic, for example the Commercial Terms of Service (https://www.anthropic.com/legal/commercial-terms), and under the Service Specific Terms (https://www.anthropic.com/legal/service-specific-terms).